**Wouldn't it be simpler to switch on Enterprise Frontier Safeguards for our whole AWS Organization, so every customer we serve through Amazon Bedrock is covered at once?**

It would undermine the setup. For a platform serving Claude to its own end customers, Enterprise Frontier Safeguards (EFS) should be on only for the Bedrock projects of eligible end customers. Each of them must be isolated in their own project, and you attest to eligibility separately for every one. Enabling EFS across the AWS account or the AWS Organization defeats that isolation.

There is also an operational risk: requests that don't name a linked project, meaning a project tied to an end customer's user profile, can start failing with a 400 error.